A legitimate request is sometimes stopped by an automated safety check (a classifier), and Anthropic continues working to make that happen less often. It tunes the classifiers to cut false positives, takes various account trust signals into consideration, and lets user feedback guide the effort. The safeguards in question were set in line with gains in capability over Claude Opus 4.8. They belong to Claude Opus 5.6, Opus 5.5 and Opus 5, which are more capable than Opus 4.8 in many areas.